**Q: Just saved the BigQuery connector in Claude Tag. How do I know it works?**

Run two checks. In a channel where the connector is on, start a new thread and ask:

```text
@Claude what can you access from this channel?
```

BigQuery shows up in Claude's list once the connector is live. Next, confirm that a real query runs against a dataset you granted to Claude's service account, substituting your own dataset and table names:

```text
@Claude how many rows are in <dataset>.<table>?
```

Use a new thread for the first check, because new threads pick up the connector on their own, while in an existing thread you have to ask Claude to use the service by name.